Over several months, a grant writer has built a set of skills and connectors in Claude Cowork. Now she wants the same help while filling in an online application, and she assumes she will have to rebuild everything inside her browser.

She does not. The side panel of Claude in Chrome, Anthropic's browser extension, now runs a full Claude Cowork session. Because it is a complete Cowork session, the skills, plugins and connectors she has already built are there when she opens the panel. Nothing needs to be set up in the browser. She opens the application page, opens the side panel, and works with the same setup she uses in Cowork elsewhere.